Giving each Claude Managed Agents session its own container is the job of a short chain of programs in the MongoDB cookbook's self-hosted sandbox. Inside the container, the entrypoint is `ant beta:worker run`. That container is launched with `docker run` by `on-work.sh`, which runs once per claimed work item. The claiming is done on the host by `ant beta:worker poll`, which receives the script through its `--on-work` flag. At the top of the chain is `start.sh`, which builds the Docker image and execs the poller.